Which organization pays for usage in Claude Desktop on 3P with the Claude API can depend on a choice the user makes. When the third-party inference configuration sets `inferenceProvider` to `anthropic` and supplies neither a static key nor a credential helper, the app sends the user to the browser to log in and pick a Claude Console (API) organization, and that organization receives the bill. This flow is called Claude Console sign-in.